**Valid signature, wrong fit for the rule**

A JWT can verify correctly and still be denied by Claude Platform because its claims don't satisfy the Workload Identity Federation rule. Start with the token's `aud`: it needs to contain the rule's `audience` exactly, and for an array one exact element is enough. Then read `sub`, where letter case matters and the whole value must match unless the rule's `subject_prefix` ends in `*`, which matches by prefix. Finally, each same-named top-level claim in the token is compared with its key in the rule's `claims` map.